In a slide-deck builder written in Go, Claude fills slides by calling a function that the SDK runs automatically. The developer wants to switch on a per-function setting for how its input streams and can't tell where it goes. The handler also assumes that arguments always match the declared shape.

The setting is `EagerInputStreaming`, and the helper is the beta streaming tool runner in the Claude API Go SDK:

```go
runner := client.Beta.Messages.NewToolRunnerStreaming(tools, anthropic.BetaToolRunnerParams{BetaMessageNewParams: params, MaxIterations: 5})
```

The tool stays in `tools`, a `[]anthropic.BetaTool`. To set the field, the developer also adds a `BetaToolParam` to `params.Tools`, where `params` is a `BetaMessageNewParams`. That entry carries `EagerInputStreaming` along with the tool's `Name()`, `Description()` and `InputSchema()`.

The handler's assumption needs fixing as well. The runner doesn't validate tool input against the schema, so the slide handler must check the input itself before using it.